**`Sessions on this host can't be listed.`**

`Sessions on this host can't be listed.` appears when `/resume`, the slash command for continuing a saved session, can't load its list in a Claude Desktop SSH remote session. It means that the device or the host doesn't qualify for resuming. A host that runs Windows is one example. To find other causes, check the log.